Before granting access to the Security posture page in claude.ai, consider that comments are not filtered by role. A newly added member will read what colleagues wrote, including anything saved before the access was granted. The member will also see comments on an accepted risk for an automatic or information-only control, which the page labels "reasons". This matches what an Owner sees, and it comes with either **Can view** or **Can manage** on a custom role.